**Two variants in my hillclimb report have WARNING badges, but they look different. Are they the same problem?**

Probably not, because two separate optional fields on a `Variant` in a `hillclimb/v2` `state.json` each produce a WARNING badge. `suspicious`, shaped `{ note: string }`, makes the renderer show a WARNING badge with a tooltip. `errors` produces a badge reading "WARNING N not scored", which covers attempts that are never counted in the means. The "not scored" wording therefore points to `errors`, while a WARNING badge with a tooltip points to `suspicious`, as in this variant:

```json
{ "id": "v2", "suspicious": { "note": "Score jump needs a manual check" } }
```